**Q: I'm new to all this, so sorry if it's basic. The Databases on AWS plugin page talks about Aurora DSQL a lot. What kind of thing is that supposed to be?**

The listing of the Databases on AWS plugin in the Claude marketplace characterizes Aurora DSQL as a serverless, distributed SQL offering that you develop applications with. The wording appears in the description of the plugin's `dsql` component, which begins "Build with Aurora DSQL" and lists tasks such as managing schemas, executing queries and loading data. It finishes with "develop applications with a serverless, distributed SQL…", and the displayed text is cut off at that point. The words to remember from the listing are serverless, distributed and SQL.